For work on Mixpanel events in Claude, the relevant tools are Get-Events, Get-Event-Details and Edit-Event. Properties have three of their own: Get-Property-Names, Get-Property-Values and Edit-Property. Projects are covered by a single tool, Get-Projects. These seven are part of the tool set of the Mixpanel connector in the Claude marketplace on claude.com.